`search-discovery` and `purchase-research` are two shopping flows in the anthropics/commerce-agents reference. `search-discovery` calls `search_products` and `get_product_details`, and its presentation tools are `present_products` and `present_comparison`. `purchase-research` calls `search_policies` for buying guides along with `search_products` and `get_product_details`, and it presents with `present_guide`, `present_comparison` and `present_products`. Each of the two flows also uses `web_search`, but only when `enable_web_search` is set.